**Ticking three boxes with one piece of evidence**

A project manager at a pet-sitting app has a rollout sheet with three rows: safety data stored, review material stored, and new workspace switched over. The developer saw fresh files in the shared cloud bucket and marked all three done.

Only the first row is supported. In customer-owned storage for Enterprise Frontier Safeguards (EFS, in beta), new objects under `slab/` show that Sealed Safety Data arrives. They say nothing about Transcripts or Safety Cases, the unsealed material that your team can read.

The third row fails for a different reason. Another workspace already sends data to this bucket, so new objects don't show that the new workspace's storage change took effect. In that situation, ask your Anthropic account team before you send real traffic to the new workspace.